An industry analyst writing about software startups wants to know whether the number of clouds a model runs on ever affects a vendor's choice, or whether output quality is all that counts.

Anthropic's case study on Gradial, an AI platform for enterprise marketing execution, gives a case where it mattered. After Gradial's evaluations singled out Claude's long-context reasoning and structural awareness, Claude's availability across AWS, Azure and GCP reinforced the decision to use it. That availability lets Gradial meet customer compliance requirements across different cloud providers, including for highly regulated customers in financial services and healthcare. Gradial deploys Claude both directly and through cloud providers, integrated in each case into the execution harness that the team built around it.